After moving her team's note-taking app from a test server to its production address, an engineer at a consulting firm opened it inside Zoom and saw an empty panel. It had loaded fine the week before.

According to the Zoom Apps SDK preflight runbook, which ships with the partner-built Zoom plugin in the anthropics/knowledge-work-plugins repository, the domain allowlist is the first thing to check when a Zoom App's panel is blank or refuses to load. The allowlist is the set of domains registered for the app in Zoom Marketplace, and the runbook says to whitelist the exact dev and prod domains that the app uses.

For this engineer, the step is to compare the new production domain with the allowlisted entries and add it exactly as the app uses it, keeping the development domain listed as well if she still works against it.